A DevOps startup is preparing an agent that rewrites infrastructure configuration across a customer's repositories. A run that breaks off partway wastes a lot of work, and the developer is unsure how much reply length to allow on the Claude API.

The relevant parameter is `max_tokens`, which caps a single response. For agentic work, set it to 64,000. When a single cut-off attempt is costly, as it is for this product, use 128,000, the maximum. Responses that large should be streamed. The application should also inspect the stop reason and treat `stop_reason: max_tokens` as a failure, since the response ran out of room. A high cap does not itself add a charge, because the startup pays for tokens generated. To spend less, the developer lowers the effort parameter, which the model can see, while the cap stays invisible to it.